`MERCHANT_ID`, `MERCHANT_OPERATOR` and `MERCHANT_TIMEZONE` are the three environment variables that set the session for `run_morning_digest.py`, the script in Anthropic's commerce-agents repository that runs the merchant digest without an operator. `MERCHANT_ID` defaults to `acme-retail`, the mock merchant of the retail example. `MERCHANT_OPERATOR` defaults to `scheduled-digest`. If `MERCHANT_TIMEZONE` is left unset, the script treats the local date of the machine it runs on as today.